Bundled content in an Agent Skill on Claude Platform faces no practical limit. The reason lies in how Skills load: a Skill is a directory of files, and a file consumes no context until Claude accesses it. Comprehensive API documentation, large datasets or extensive examples can therefore be included. Whatever portion goes unused in a task carries no context penalty.